A volunteer who mentors first-time founders at a public library wants a short list of early mistakes to warn them about. Anthropic's Founder's Playbook, a guide to building an AI-native startup, names three challenges for the Idea stage, the research and validation phase before building:

1. Mistaking building for validating: treating a prototype's existence as proof of the idea.
2. Premature scaling: committing to a product path before validating that it is worth committing to.
3. Loss of objectivity: using AI to find evidence for what the founder already believes.

The Playbook says the most important work of a startup happens in this stage because the most consequential mistakes are made there. It also identifies a common thread that the mentor can pass on: the majority of these challenges involve moving faster than the founder's understanding justifies. It expects founders who proceed with thoughtfulness and deliberation to make steady progress.